Your organization owns the claude.ai project and nobody has deleted it, yet an attempt to set its `cost_code` label fails with `404`. Start with two questions. Is the project protected with trusted devices? Did claude.ai make the project for one of its own features? A yes to either explains the error, though other projects can return it too. Both kinds of project are excluded from the Admin API's project tag endpoints, the beta interface that eligible Claude Enterprise organizations use to label projects for cost reporting.